**The preparation step that calls a connected tool never fires**

Kwame's team connects Claude Code to an internal service through an MCP server, which exposes tools that Claude Code can call. He wanted one of those tools invoked whenever a new machine is prepared with `claude --init-only`, so he registered a hook with `type: "mcp_tool"` on the `Setup` event. The service never received a call.

Claude Code supports several kinds of hooks in general, including shell commands, HTTP endpoints, MCP tool calls, LLM prompts, and subagents. The `Setup` event is narrower: only `type: "command"` hooks run on it. A `type: "mcp_tool"` hook placed on `Setup` is always skipped, so adjusting its matcher won't help.

Kwame rewrote the step as a shell script that does the work itself and registered it with `type: "command"`. The script receives the event's JSON on stdin.